Olu inherited an older app whose permission requests end in whole words such as "read" and "write", while the newer examples he finds end in short letter codes. He needs to translate one style into the other. The smart-auth.md reference in the fhir-developer skill of Anthropic's Claude for Healthcare plugin explains that the words are SMART on FHIR v1 scopes, which are legacy but still widely used:

```
<context>/<resource>.<read|write|*>
```

The letters belong to SMART v2, the current standard, where c is create, r is read, u is update, d is delete and s is search. The mapping is `.read` to `.rs`, `.write` to `.cud` and `.*` to `.cruds`. His `patient/Patient.read` therefore equals `patient/Patient.rs`, `patient/Patient.write` equals `patient/Patient.cud`, and `patient/Patient.*` equals `patient/Patient.cruds`.